# Briefing: What a Zoom macOS Meeting SDK Team Should Keep and How It Should Read the Docs

**Audience:** developers of macOS apps that use Zoom's Meeting SDK (software development kit).

**Basis:** the macOS versioning and compatibility reference in the partner-built Zoom plugin for Claude, published in Anthropic's `knowledge-work-plugins` GitHub repository.

**Two documents to maintain locally**

The reference recommends that a team keep two records of its own, each for a different purpose.

| Record | What it covers |
|---|---|
| Release checklist | Host-only flows and webinar-specific flows |
| Local upgrade notes | Exact behavior changes across SDK upgrades |

The release checklist is listed among the reference's compatibility practices. It is scoped to flows that only a host uses and to flows particular to webinars.

The upgrade notes answer a limitation that the reference observes in the SDK package: its changelog is external-link based. Since the packaged changelog points elsewhere, the advice is to write down exact behavior changes locally.

**One caution about Zoom's documentation**

Advanced features appear in the macOS Meeting SDK docs under both top-level paths and nested paths. The Zoom plugin's reference says to treat these as "parallel documentation organization, not separate APIs." As an example, a developer who meets an advanced feature once at the top level and again in a nested location is looking at two arrangements of the docs and has no second API to integrate.

**Where these points sit**

The changelog remark and the documentation-path remark are grouped together in the reference as contradiction and drift notes, while the checklist belongs to its compatibility practices.